**Q: Wholesale orders, returns, sales events: what does the inventory-planner skill do with them?**

The inventory-planner skill in Anthropic's small-business plugin treats all three as distortions of velocity, the units an item sells per day, and gives Claude a rule for each.

- **Bulk or wholesale orders.** A single order well outside the normal order size distorts the window it lands in. Claude is told to identify it, report it, and offer the numbers both with and without it.
- **Returns.** These are netted out of the period in which the items were sold, not the period in which they came back.
- **Promotions.** A period with a discount running is not a baseline. If promotion data is available, those periods get marked. If it is not available and the owner mentions a sale, Claude is told to ask.